More cache markers looked like the fix when a podcast research assistant on Claude Haiku 4.5 kept missing its prompt cache. The developer put one cache breakpoint on the `tool_result` holding a transcript and another on the producer's new typed question, and the misses continued.

Placement can't solve this. A thinking block, the reasoning Claude writes before a step, can't have `cache_control` and is cached as part of the content before a later breakpoint. Claude Haiku 4.5 removes all earlier thinking blocks when a user message that isn't a tool result is sent, and the cache misses from the first removed block. Both breakpoints sit after that block, so neither prevents the miss. The same holds for Claude Sonnet 4.5, Claude Opus 4.1, Claude Opus 4 and Claude Sonnet 4 where they're still served.

Keeping the blocks allows hits across a conversation, through thinking block clearing or a model such as Claude Haiku 5.5.